**Showing rolling and weekly claude.ai limits in Claude Code**

A claude.ai Pro, Max, or Ultra subscriber can track two rate limit periods from a custom status line, the script-generated bar at the bottom of Claude Code. Weekly usage is found under `rate_limits.seven_day` in the JSON that the script receives on stdin, and usage in the rolling window is under `rate_limits.five_hour`. The data is not there until the first API response has come back, so the Python lookups below tolerate missing keys:

```python
rate = data.get('rate_limits', {})
five_h = rate.get('five_hour', {}).get('used_percentage')
week = rate.get('seven_day', {}).get('used_percentage')
```